Token validation needs to distinguish between sign-in and refresh when an app uses the beta for signing in with Claude. An ID token obtained by refreshing doesn't report when or how the person authenticated, doesn't indicate whether the address is verified, and doesn't echo the value from the authorization request. Those gaps correspond to `auth_time`, `amr`, `email_verified` and `nonce`. On the refresh path, leave out any check of `nonce`.